When a session on a self-hosted Claude Managed Agents server hits its budget, the agents of a dynamic workflow run (beta) that are still running each complete their current model request. Fewer simultaneous agents means a smaller overshoot. Two values in the settings file reduce that concurrency once you lower them and apply the change: `workflows.max_live_threads` for all runs of a session together, and `workflows.max_live_threads_per_run` for every new run.